Before she lets Claude Code work repeatedly on her team's project, an engineering manager at a small game studio has one question: how does she set it up so that the work actually comes to an end?

Anthropic addresses this in its webinar "Startup Builds: Getting Started with Loops," which is about loops in Claude Code. One of its listed lessons is "How to build a loop that finishes," and it names three steps for doing so: define what done means, set a budget, and add a checkpoint. The webinar's description says viewers learn this by seeing how to build a working loop live. Mark Nowicki of Anthropic's Applied AI team leads the session, and the manager can watch it on demand on claude.com.